**Post-incident summary: a screenshot job that lost its browser**

*Context.* A team used Claude Managed Agents (beta) to capture dashboard screenshots and chart page-load timings. The job ran in a cloud sandbox, the Linux container that Anthropic hosts for a `cloud` environment.

*What changed.* The task instructions were edited to run the script with `python3.13` and to install a pinned Playwright release first. Playwright is the browser automation library that drives the screenshots.

*What broke.* Two things failed. The newly installed Playwright went looking for a browser build that the sandbox does not contain. The charting step could not import pandas or Matplotlib.

*Why.* Calling `python3.13` was a valid way to reach that interpreter, since each extra Python version has its own command. (Node.js and Ruby work differently: they switch the current shell with `source use-node-24` or the matching `use-ruby-*` script on `PATH`.) The bundled libraries, however, belong to the default `python3`, which is 3.11. That covers NumPy, pandas, Matplotlib, openpyxl, python-docx, python-pptx and pypdf; none is pre-installed for 3.10, 3.12 or 3.13. The Python Playwright package is likewise installed for `python3`.

*A false lead.* An engineer concluded that no browser existed because none appeared on `PATH`. Chromium is present at `/opt/pw-browsers/chromium` and is simply not on `PATH`. The sandbox sets `PLAYWRIGHT_BROWSERS_PATH` to `/opt/pw-browsers`, which lets the pre-installed packages locate it without configuration.

*Fix.* The install step was removed and the script went back to the default interpreter:

```bash
python3 capture_dashboards.py
```

*Follow-up.* A request to add Firefox and WebKit screenshots was declined for this setup. The sandbox ships Playwright for Python and Node.js with Chromium as its only browser.